`claude-code-self-hosted-runner` and `claude-code-self-hosted-orchestrator` are the two groups of sample Prometheus alert rules for Claude Code self-hosted environments, a public beta on Team and Enterprise plans. The first group watches runners, the processes that execute Claude Code cloud sessions on your hosts. The second watches the optional autoscaling orchestrator, which starts runners as sessions queue. Treat both groups as a starting point and tune their thresholds for your fleet size and SLOs.

```yaml
groups:
  - name: claude-code-self-hosted-runner
    rules:
      - alert: ClaudeRunnerPollStale
        expr: claude_code_self_hosted_runner_last_poll_age_seconds > 60
        for: 2m
        labels: {severity: warning}
  - name: claude-code-self-hosted-orchestrator
    rules:
      - alert: ClaudeOrchestratorDisconnected
        expr: claude_code_self_hosted_orchestrator_connected == 0
        for: 2m
        labels: {severity: critical}
```

The excerpt shows the first rule of each group.